**Can an agent tell that its memory update was lost to a conflict?**

No error tells it. When a Claude Managed Agents (beta) agent in a self-hosted sandbox saves a note to a memory file that was also updated remotely since the last sync, the worker later overwrites the note with the store's copy and logs a warning that stays out of the agent's view. Re-reading the file shows the current content, and the agent can then make its change a second time. The original `write` or `edit` call succeeded, so its result is no proof that the change survived.